**Q: My manager says that once Claude is "HIPAA-ready," Anthropic has taken care of HIPAA compliance for us. Is that right?**

No, your manager has the term wrong. For Claude products, "HIPAA-ready" means that the product is configured to support your organization's HIPAA obligations under its Business Associate Agreement (BAA) with Anthropic. It describes how the product is set up, for example after the Primary Owner of a Claude Enterprise organization applies the unified HIPAA configuration. Compliance itself remains your organization's responsibility, and a HIPAA-ready configuration doesn't transfer it to Anthropic.